The Token Efficiency Audit plugin, listed in the Claude marketplace for auditing and optimizing token usage, includes two components. Under the heading "What's included", its listing names them as `token-efficiency-audit` and `token-efficiency-expert`. The first of these carries the same name as the plugin itself, written in lowercase with hyphens.